# Runbook: a Claude Managed Agents session has paused with `budget_reached`

**What you are seeing.** A session on Claude Managed Agents stopped working and reports `stop_reason: budget_reached`. The session is paused because its spend arrived at its session budget, or went a fraction beyond it, so a final cost slightly above the cap is expected.

**What the budget measures.** A session budget is a dollar ceiling on the list cost of one session. The platform meters three things toward it: tokens, web searches, and the time the session spends running. Enforcement happens on the platform as a hard stop, and it is available for any model that has a list price.

**Steps.**

1. Check the unit. The budget amount is expressed in cents, so "500" means $5. A team that meant $500 and entered "500" gets a pause at one hundredth of the spend it planned for.
2. Check where the number came from. A deployment gives the same budget to every session it starts, so if many sessions from one deployment pause at the same cost, review the deployment's budget.
3. Decide whether the work deserves more money. If it does, raise the budget, and the session resumes.

**Use the control that matches the problem.** The session budget bounds what a whole session can spend. `max_tokens` does a separate job: it bounds the length of one response. Set each one where it applies, and keep a workspace spend limit behind both as the last backstop.